A school timetabling product asks Claude to write and run code that searches for a clash-free schedule. The search can run long, so the developer added a line to every prompt reminding Claude to keep each run short.

The code execution tool can supply that information itself. Each cell, meaning one piece of code that the tool runs, has a 90-second execution time limit. Version `code_execution_20260521`, supported from June 11, 2026, disclosed that limit in the tool description. With the number in view, Claude can budget long-running cells, for example by planning the search in pieces that fit within 90 seconds.

To adopt it, the developer names this version as the tool's type:

```
"type": "code_execution_20260521"
```

No beta header was required. The version told Claude about the limit; the limit itself was still 90 seconds for each cell.